A training coordinator wants to post a clip from a product demo on the team's shared drive. The developer who captured it handed over unprocessed frames in a `.yuv` file, and the coordinator asks for a normal video file instead.

The developer can follow the Zoom Video SDK for Linux guide in the partner-built Zoom plugin, hosted in anthropics/knowledge-work-plugins, which converts raw YUV video to MP4 with a single ffmpeg command:

```bash
ffmpeg -f rawvideo -pixel_format yuv420p -video_size 640x360 -framerate 30 -i video.yuv -c:v libx264 output.mp4
```

Everything before `-i` describes the input: raw frames, the yuv420p pixel format, a 640x360 picture and 30 frames per second. After the input file `video.yuv`, the option `-c:v libx264` selects the video encoder, and `output.mp4` names the result. That MP4 file is what the developer sends back to the coordinator.